A knowledge manager at a design studio wants a script that looks up details about the team's Zoom documents, corrects those details where needed, and shows what sits beneath a given file. The Zoom Docs API has three File Management operations for these jobs, listed in the Zoom plugin's reference in Anthropic's knowledge-work-plugins repository:

```
GET   /docs/files/{fileId}            QueryFileMetadata
PATCH /docs/files/{fileId}            ModifyMetadata
GET   /docs/files/{fileId}/children   ListAllChildren
```

`QueryFileMetadata` gets a file's metadata. `ModifyMetadata` uses the same path with PATCH to modify that metadata. `ListAllChildren` adds `/children` to the path and lists all children of the file. Each path follows the base URL `https://api.zoom.us/v2`, with the file's identifier in place of `{fileId}`. The reference says to confirm each operation's exact scopes on the Zoom API Hub first.